# Questions and Answers: Teacher Prompts in Grades 3–8 Science Lessons

These answers describe the science reference of the `k12-lesson-plan-creation` skill in Anthropic's k12-teacher-skills repository.

**What does a grades 3–5 teacher say when launching a lesson?**
After showing a specific, puzzling observable event without revealing its explanation, the teacher asks, "What do you notice? What do you wonder? What questions do we need to answer to explain this?" The driving question is posted, and the bridge to earlier lessons is explicit: "Last time we figured out ___. Does that help us here?"

**How is grades 3–5 discussion guided?**
The Sensemaking Discussion begins with Think-Write-Pair-Share and then goes whole class. Student contributions are sequenced so that simple observations come first and mechanistic explanations follow. The teacher also pushes explicitly toward the crosscutting concept, for instance by asking what a pattern in the data says about cause and effect.

**How does a grades 6–8 launch differ?**
The event is specific and complex, the unit driving question is posted, and the teacher connects it to the unit storyline. Before any investigating, students write a short initial explanation that they will revisit.

**When do they revisit it?**
That happens in the Formative Check at the end, when they compare it with their revised explanation and answer, "What changed in your thinking? What specific evidence caused that change?"

**Which questions guide model revision in grades 6–8?**
Two questions apply to the individual and/or class consensus model: what does it now explain that it couldn't before, and what does it still not explain? Because revision is cumulative, the class consensus model should visibly display the lesson-to-lesson progression of understanding by the unit's end.